**How do I embed the actual image bytes in a Claude request from Python?**

*I want the picture's data inside the Messages API call itself, but I'm unsure how to encode it and which fields to fill in.*

Use an image block whose source type is `base64`. Besides `type`, the `source` object carries `media_type`, which names the format, and `data`, which holds the encoded image as a string. This Python code fetches a JPEG with `httpx2`, encodes it, and builds the block:

```python
import base64
import httpx2

image_url = "https://platform.claude.com/docs/images/vision-example.jpg"
image_data = base64.standard_b64encode(httpx2.get(image_url).content).decode("utf-8")

image_block = {
    "type": "image",
    "source": {
        "type": "base64",
        "media_type": "image/jpeg",
        "data": image_data,
    },
}
```

The `.decode("utf-8")` call turns the encoded bytes into text. Add `image_block` to the `content` array of a `user` message.